The basic recovery strategy for an interrupted Messages API stream on Claude 4.5 and earlier models has three steps. First, save all content that arrived successfully before the error. Second, build a continuation request, a new API request that includes the partial assistant response as the beginning of a new assistant message. Third, resume streaming to receive the remainder. Claude 4.6 and later models use a user message in the second step instead. A stream with structured outputs or strict tools should be discarded and resent.